Before shipping, an engineer on an internal wiki tool wants a test fixture for a Claude answer that runs out of room partway through. He needs to know what such a response contains.

Resumable Messages (beta, header `resumption-2026-10-08`) gives that stop a defined shape. Take a request to `claude-opus-5-6` for a 20,000-word guide to SQL indexes with `max_tokens=32768` and `resumption` enabled. In this example the model finishes a `thinking` block and reaches the limit inside a `text` block:

```json
{
  "id": "msg_01XFDUDYJgAACzvnptvVoYEL",
  "type": "message",
  "role": "assistant",
  "content": [{ "type": "thinking", "thinking": "", "signature": "EqQBCgIYAhIM..." }],
  "incomplete_content": [{ "type": "incomplete_text", "text": "An ind", "citations": null }],
  "stop_reason": "max_tokens",
  "stop_details": {
    "type": "max_tokens",
    "resumption": { "type": "available", "token": "Er0BCkYIBxgC..." }
  }
}
```

The finished `thinking` block is in `content`, and the partial text is in `incomplete_content`. Both `stop_reason` and `stop_details.type` say `max_tokens`, and the `available` token lets a second request continue the turn.